**Q: New to this. What do I need installed, and what do I type, to get the commerce-agents retail demo running?**

The demos in anthropics/commerce-agents need Python 3.11+ and Node 22. Clone the repository, create a virtual environment, install, add your API key, and run a vertical:

```bash
git clone https://github.com/anthropics/commerce-agents.git && cd commerce-agents
python3 -m venv .venv && source .venv/bin/activate
pip install -r requirements.txt
cp .env.example .env
(cd examples && npm ci)
python scripts/run_demo.py retail
```

The `pip install` step brings in the seven packages and their pinned dependencies. After copying `.env.example`, add your `ANTHROPIC_API_KEY` to `.env`. One `npm ci` in `examples` is enough, because the eight web apps share one workspace. The last command starts the API on port 8000 and the retail storefront on port 3000.